**Why an old widget may stay live beside a newer one**

An MCP App widget in Claude can keep its live state although a newer copy has mounted, even with the supersession pattern in place. One cause is a tool result that carried no election key, the server-minted `createdAt` and `seq` values in `structuredContent`. In the basic TypeScript listener for the `toolresult` event of `@modelcontextprotocol/ext-apps`, the step that broadcasts the key sits behind a `Number.isFinite(sc.createdAt)` check. Without the key, that check fails and `announce()` is never called.